Package metadata can go stale, and a LICENSE file can be wrong. Because of both risks, a license review that looks only at metadata is not enough under Anthropic's guidance for Claude, which calls for reading the license text itself for each package. This rule is one of the workflow points in `oss-review`, the open source compliance skill that ships with the `ip-legal` IP Counsel plugin in the claude-for-legal repository.